Two vendor contracts sit on a contracts manager's desk, and both limit liability to twelve months of fees. He wants to know whether he can treat them as equivalent.

That depends on which damages each limit reaches. In Anthropic's claude-for-legal repository on GitHub, the commercial-legal plugin's vendor-agreement-review skill tells Claude to establish whether a cap applies to all liability or only to direct damages. The skill's reasoning is that a 12-month cap on direct damages, with consequential damages left uncapped, is a completely different position from a 12-month aggregate cap. The two clauses share a number while covering different exposure.

For each contract, Claude is therefore instructed to state both treatments explicitly in the finding: how direct damages are handled, and how indirect or consequential damages are handled. The plugin's output is a draft for attorney review, so a lawyer verifies the reading.